**Limiting the permissions Claude Code requests from an MCP server**

*The authorization server for our Slack MCP server offers far more permissions than I'd like to hand over. I assume I list the ones I want as a JSON array somewhere?*

The setting is `oauth.scopes`, but it takes one string with the scopes separated by spaces, following the `scope` parameter format of RFC 6749 §3.3, not an array:

```json
{
  "mcpServers": {
    "slack": {
      "type": "http",
      "url": "https://mcp.slack.com/mcp",
      "oauth": {
        "scopes": "channels:read chat:write search:read"
      }
    }
  }
}
```

This pins what Claude Code asks for during the OAuth authorization flow, and it's the supported method for holding a server to an approved subset. The pinned list wins over both `authServerMetadataUrl` (a manually configured metadata URL) and any scopes discovered at `/.well-known`.